**How can I spot idle runs among the open ones?**

*I already filter session events on `workflow_run.created` and `workflow_run.status_ended`. Claude Managed Agents beta, dynamic workflows. I want to alert on runs that aren't moving.*

Extend the `types[]` filter with `workflow_run.status_running` and `workflow_run.status_idle`. For each open run, the newest status event says whether it is running or idle. A run may have no status event yet, so allow for that case.

Be careful about building alerts on this alone. `workflow_run.status_running` doesn't prove that any thread is at work, and a run paused after an interrupt might still show as running. An alert that fires only on `workflow_run.status_idle` can therefore miss a run that has stopped making progress.